**Two ways to describe a tool's arguments to Claude**

Tool use on the Claude API begins with a request that carries a `tools` array next to the user message. Anthropic's "Build a tool-using agent" tutorial, which grows a calendar agent over five independently runnable programs ("rings") from one hardcoded call to the SDK tool runner, shows two ways to fill that list in Python.

**Writing the definition out.** An entry has a `name`, a `description` and an `input_schema`. The last of these is a JSON Schema object that describes the arguments Claude should pass.

```python
{
    "name": "list_calendar_events",
    "description": "List all calendar events on a given date.",
    "input_schema": {
        "type": "object",
        "properties": {"date": {"type": "string", "format": "date"}},
        "required": ["date"],
    },
}
```

When Claude calls this tool, the response includes a `tool_use` content block with the tool's name, a unique `id` and a structured `input`. Your code runs the tool and returns a `tool_result` block whose `tool_use_id` repeats that `id`.

**Deriving it from a function.** For the beta tool runner, the Python SDK offers the `@beta_tool` decorator. It converts a plain function into a runnable tool and takes the input schema from the function's signature.

```python
import json
from anthropic import beta_tool

@beta_tool
def list_calendar_events(date: str) -> str:
    """List all calendar events on a given date.

    Args:
        date: Date in YYYY-MM-DD format.
    """
    return json.dumps({"events": []})
```

In the first style the schema is a dictionary kept apart from the code that does the work. In the second, schema and implementation sit together, and the function itself goes into the runner's `tools` list.